An integration test keeps failing for a taxi-dispatch tool. It asserts that the agent writing demand summaries every 20 minutes starts at the very second listed when the job was created.

The test expects more precision than scheduled deployments in Claude Managed Agents (beta) provide. The timestamps in `schedule.upcoming_runs_at`, returned when a deployment is created, reflect the configured cron schedule exactly. They are the right thing to assert on when confirming that the schedule was set correctly.

Actual execution is jittered to distribute load. The jitter is up to 15 percent of the interval between runs, with a minimum of 5 seconds and a maximum of 9 minutes. For a 20-minute interval, 15 percent comes to 3 minutes. For a daily or weekly schedule, the 9-minute ceiling applies. A check on real start times needs a tolerance of that size.